**Two headaches in our Zoom Video SDK React Native app: sometimes the media state just freezes, and ever since we updated, behavior has been all over the place. Where would you look?**

Each symptom has its own branch in the fast decision tree of the Video SDK React Native runbook, which comes with the partner-built Zoom plugin for Claude in anthropics/knowledge-work-plugins. Stuck media state points to a listener binding or ordering issue, or to a permission or device problem. For ordering, the runbook's lifecycle has event listeners registered at SDK initialization, before the join. Inconsistent behavior after an update points to a version mismatch between the wrapper and the native SDK, so compare those two versions.